Priya, a platform engineer, added a database helper with `claude mcp add` last week. Her teammate put a second one in the repository's `.mcp.json`. In their Code sessions in Claude Desktop on 3P, neither helper appears, and she suspects a typo.

The definitions may be fine. Claude Code lets a user define MCP servers in three places: the `~/.claude.json` file, a project's `.mcp.json`, or the `claude mcp add` command. Defining a server doesn't guarantee that it loads. Claude Desktop translates several of its configuration keys into Claude Code managed settings and supplies them to the session as policy, and that policy decides which servers load.

Priya's next step is to ask her administrator which keys are set, such as `managedMcpServers`, `strictPluginOnlyCustomization`, `isLocalDevMcpEnabled` or `allowedPluginMcpServers`.